Getting a custom model ready for deployment takes testing and refinement until it meets the customer's performance goals, work that is done in the Amazon Bedrock console or through the API. Before that stage, the customer supplies high-quality examples of the ideal outputs for a task, known as prompt-completion pairs, and the fine-tuning API builds the custom model from them. These are the steps Anthropic laid out in its July 10, 2024 preview announcement for fine-tuning Claude 3 Haiku.